**`usage.list_cost.amount` in Claude Managed Agents**

`usage.list_cost` is the list-price cost that Claude Managed Agents (beta `managed-agents-2026-04-01`) reports on threads and sessions. Its `amount` is an integer written as a string and expressed in minor units of USD, meaning cents: `"131"` stands for $1.31. In Python, convert the string to a `Decimal` and divide by 100 to display dollars:

```python
from decimal import Decimal

def usd(money) -> str:
    return f"${Decimal(money.amount) / 100:.2f}"
```

Pass the `list_cost` object itself to this helper, as in `usd(usage.list_cost)`.